**`Read(/secrets/**)` in Claude Code user settings**

`Read(/secrets/**)` as a deny rule in user settings (`~/.claude/settings.json`) blocks `~/.claude/secrets/**`. It leaves a `secrets` directory in the project unblocked, because a single leading slash in user settings resolves under `~/.claude`. A user-settings rule that has to apply inside every project needs a `//` absolute path or a `~/` home-relative path, as in this Claude Code rule for `.env` files:

```json
{
  "permissions": {
    "deny": [
      "Read(//**/.env)"
    ]
  }
}
```